Contributors outside the `modelcontextprotocol` organization cannot open pull requests on the Model Context Protocol (MCP) specification repository, yet they can still write a specification or docs change and be credited for it. A member or maintainer opens the pull request on request, once the author has posted a link to the work in the issue or channel where it was raised. That work, limited to one concern per change, lives on a branch pushed to a fork or to a working group repository where the author has write access.